**Which Claude models does Carvana run? Just one across the board?**

Several. At the time of Anthropic's case study, Claude Tag defaulted to Opus 5, which Carvana had found very well-suited to the range of tasks run through Tag. Across the company, teams used Opus, Sonnet, and Haiku based on the needs of each workflow. Carvana's experience with Claude goes back further than Claude Tag. Its internal testing group, known as the Pathfinders, had been testing Claude models since Sonnet 3.5, using them for coding and other complex, multi-step work.